# Glossary: five terms for eval hill-climbing

Eval hill-climbing improves a Claude-powered app by changing it repeatedly and measuring each version against one fixed eval. The terms below appear in the order a run needs them.

**Train and test split.** The eval cases are divided once. Train cases are the ones whose transcripts may be studied. Test cases are scored but never opened by whatever proposes changes.

**Baseline.** This is the run of the unmodified app over the full eval set, at the number of repetitions per prompt (reps) that the user chose. It happens before the loop begins and is recorded in two places, the `baseline/` directory and `_state.json`.

**Environment fingerprint.** Saved with the baseline, it describes the conditions of the measurement: repo commit, lockfile hash, local patches or stubs, disabled tools and model id.

**Round.** One pass of the loop has four stages that always come in the same sequence: analyze, apply, run, record. Two rules bind every round with no exceptions. Transcripts are read from the train split alone, and neither the eval set nor the budget is altered until the user has been consulted.

**Analyzer.** The analyze stage is normally carried out by a single subagent launched through the Claude Code Task tool. It is not kept from one round to the next. Each round gets a new one, so the transcript text it reads never accumulates in the context of the outer session, which is the main session driving the loop.